Before forwarding a long guide to his platform team, Devraj, a staff engineer, wants to know where its advice comes from: theory, or work done with real companies? The document is "The AI-native SDLC playbook," written by Louis Claxton and published on claude.com on August 21, 2026. It covers using AI across the six stages of the software development lifecycle, from planning through maintenance. The playbook answers his question itself. It says it consolidated many of the real best practices that Anthropic's Applied AI team executes on a daily basis for its customers. It also credits Jim Blackhurst, Will Steuk and Jamal Arif, noting that the guide was inspired by and built on much of their previous work. Devraj can tell his team that, by the playbook's own account, the practices come from the Applied AI team's daily customer work.